Tool names such as `atlas_search` and `atlas_get` belong to a set of five used for querying Ontra data from Claude and other AI tools. The remaining three are `atlas_list_accounts`, `atlas_discover` and `system_info`. All five appear under the "Tools" heading of the Ontra plugin page in the Claude marketplace, and they are provided by the Ontra MCP Server.